# Upload versus Git synchronization: what each leaves on the Activity Feed

Plugins can reach a Claude Enterprise organization by upload or by a Git synchronization, which brings in content from a Git marketplace. The Compliance API Activity Feed records the two routes differently, which matters to anyone counting plugins from events.

| Situation | Upload | Git synchronization |
| --- | --- | --- |
| A new plugin appears | `claude_plugin_created`, for uploads through the Plugins API or in claude.ai | No `claude_plugin_created` |
| A version is stored | `claude_plugin_version_created` | `claude_plugin_version_created`, the only event for a newly created plugin |
| Attribution | For Plugins API writes, an `api_actor` carrying the key's `apikey_` ID | A `system_actor` on stored versions |

An accepted request to publish also emits `claude_plugin_created`. The `api_actor` reappears in `created_by` on the plugins and versions that the key creates. An API write that alters no field or setting leaves no record.

Marketplace events differ by route too. The first upload creates the library marketplace and emits `marketplace_created`. When an administrator or owner starts a synchronization in claude.ai, the feed shows `marketplace_updated`, the same event that marks a change to the default installation setting. Deleting a marketplace in claude.ai together with its plugins emits `marketplace_deleted` and no per-plugin events.

Removal is the weak spot. A plugin that a synchronization removes produces no per-plugin event, and the same is true when its marketplace, a member's account, or the organization is deleted. The Plugins API does not report deletions either: the plugin is missing from the next list. Re-list everything with `GET /v1/organizations/plugins` periodically to notice such removals.